**A system prompt that already mentions the advisor**

Say a developer's coding agent has an existing system prompt with a line about consulting a stronger model, and the developer wants steady timing and roughly two to three consultations per task. That line should move down. At the top goes the guidance on when to call, immediately followed by the guidance on how to weigh the reply. These are the timing block and advice-handling block Anthropic suggests for executor models using the Claude API's beta advisor tool, and both must precede every other mention of the advisor.